**Does a result that arrives late break the cache?**

A developer whose tool call finishes several turns after it started may worry that delivering the output will disturb cached content. In the Claude Messages API it usually doesn't. Async tools deliver that output as a late result, and its place is the end of `messages`, so the earlier part of the conversation normally stays as it was cached. For this reason, async tools and prompt caching can be used together.